On claude.ai and in the Claude apps, Claude Fable 5 operates with a system prompt, and anyone curious about its wording can look it up. Anthropic publishes the text rather than keeping it private. The place to find it is the system prompts overview within the release notes for Claude Platform, and the direct link to the Claude Fable 5 entry is https://platform.claude.com/docs/en/release-notes/system-prompts/overview#claude-fable-5.